Up to 96 days before a vendor patch is available, at-risk systems can be helped by validated findings that pass into the TrendAI Zero Day Initiative for coordinated disclosure, according to Anthropic's May 21, 2026 article. Those findings come from vulnerability research assisted by Claude Opus. The product using that research, to help enterprises in 185 countries spot exposure and reduce risk with virtual patching, is TrendAI Vision One.